Is the export broken, or has nothing been sent yet? A new hire at a dog-walking marketplace can't tell, because the tracing tool for the company's Claude-based scheduling bot is empty.

The Claude Console answers this on its OpenTelemetry settings page. Each destination, an OTLP endpoint that receives spans from the Claude API, has a state in the **Delivery** column:

| State | Meaning |
| --- | --- |
| **Healthy** | The last delivery succeeded. |
| **Failing** | The last delivery failed. |
| **No data** | The API hasn't tried a delivery yet. |
| **Disabled** | The destination doesn't receive spans. |

Hovering over **Failing** shows the error, and hovering over **Disabled** shows the reason. The state can be up to a minute late. Seeing **No data**, the new hire sends a Messages API request in a workspace that the destination covers, waits about a minute, and looks again.